The lead-finder skill in Anthropic's Small Business plugin rates signal, its 0 to 10 measure of what is happening at a prospect company right now, at 8 for three kinds of trigger. The first is a leadership or ownership change, since new decision-makers re-evaluate vendors. The second is funding, an acquisition or a major contract won, which brings money and new needs at once. The third is recent poor reviews of the company's current provider, which show active dissatisfaction and which the scoring guide describes as "usually the warmest signal available."